A game studio's tools programmer kept the coding conventions in a separate Markdown file and copied them by hand into the project's `CLAUDE.md` whenever they changed. The two copies drifted apart within weeks.

Claude Code 0.2.107 (May 9, 2025) made the copying unnecessary by letting `CLAUDE.md` files import other files. A line with `@` followed by a path, added to `./CLAUDE.md`, loaded that additional file on launch:

```markdown
@path/to/file.md
```

She replaced the pasted text with one such line pointing at the conventions file.

For small notes that came up mid-session, an earlier release had already offered a shortcut. Version 0.2.54 (April 2, 2025) let users quickly add to Memory by starting a message with `#`, for example `# run the linter before committing`.